`/law-student:case-brief` is a skill in the law-student plugin of Anthropic's GitHub repository anthropics/claude-for-legal. It helps a law student brief a case in the format the student will actually use in their outline. Its argument can be a case name, a citation, or the pasted text of the case, as the argument hint shows:

```
argument-hint: "[case name or citation, or paste the case]"
```

The skill's description lists the requests it is meant for: "brief [case]", "what's the holding in", "case brief", or a pasted case.